Mateo registered a Google Cloud encryption key with his organization's Claude account this morning, then noticed that he had named the wrong key. No workspace uses it yet, so he assumes that a quick edit will correct the mistake.

Google Cloud keys are an exception. The Claude API's beta Update External Key endpoint, `POST /v1/organizations/external_keys/{external_key_id}`, partially updates an external key config, the organization's CMEK record. The general rule locks `geo` and `provider_config` (the KMS provider identity and auth coordinates) only once a workspace references the config. For a Google Cloud key, however, the provider and `key_name` cannot be changed at all, whether or not a workspace is attached.

This endpoint will therefore not let Mateo swap in another `key_name` or move the config to a different provider. The `display_name` field remains editable, as it is on every config.